When a CLAUDE.md or memory rule says one thing about commit or pull request attribution and your Claude Code settings say another, Claude is told by Claude Code that your rule comes first. This holds unless the line in question comes from managed settings, the configuration an organization deploys. The lines concerned are the `commit` and `pr` text of the `attribution` setting.